No Anthropic organization, rate limits handled by Google Cloud, and Claude charges billed as Agent Platform usage: this combination describes one of the two ways to use Claude through a Google Cloud project. Google is the operator here, offering Claude models within Google Cloud's Agent Platform. The name for this offering is Claude Models on Google Cloud (Google managed).